**Troubleshooting: the Update API Key call returns 400 or 403**

*Symptom.* A request to `POST /v1/organizations/api_keys/{api_key_id}`, the Claude API's beta endpoint for updating an existing API key of an organization, comes back with HTTP status 400 or 403 in place of the updated key.

*Where to look.* The HTTP status does not identify the failure, because each of these two statuses covers two endpoint-specific error codes. The code is in the response body, as the value of `error.details.error_code`. This command prints it:

```bash
curl -s https://api.anthropic.com/v1/organizations/api_keys/$API_KEY_ID \
    -H 'Content-Type: application/json' \
    -H 'anthropic-version: 2026-10-21' \
    -H "Authorization: Bearer $ANTHROPIC_API_KEY" \
    -d '{"status": "active"}' | jq -r '.error.details.error_code'
```

*What the value can be.*

| HTTP status | `error.details.error_code` |
|---|---|
| 400 | `org_api_key_limit_exceeded` |
| 400 | `workspace_api_key_limit_exceeded` |
| 403 | `api_key_requester_unconfirmed` |
| 403 | `sandbox_egress_restricted` |

The two 400 codes look alike and differ only in their prefix, `org_` or `workspace_`, so read the whole string before reporting one. The two 403 codes are `api_key_requester_unconfirmed` and `sandbox_egress_restricted`.

*If none of the four appears.* Update API Key, like any method of the Claude API, can also return the API's general HTTP errors. Read the full response body in that case, and check the request against the endpoint's rules: `name` must be 1 to 500 characters long, and `status` must be `"active"`, `"archived"` or `"inactive"` when it is given and not null.